Trigger phrases, a keyword and a topic area can all fit in a single sentence when an author describes a Claude Code skill. The sentence opens with "This skill should be used when the user asks to", quotes what users might say, and ends with the subject under discussion:

```yaml
description: This skill should be used when the user asks to "specific phrase", "another phrase", mentions "keyword", or discusses topic-area.
```

This is the good description pattern for SKILL.md offered by `example-skill`, the reference template in anthropics/claude-plugins-official.